**The two endings of EFS setup**

Enterprise Frontier Safeguards (EFS) setup, the step that follows approval for this beta program, has two endings. One is accepting the EFS terms. The other is finishing without them, which yields only the data retention exemption for eligible internal use organizations, letting them use supported Covered Models under existing Legacy zero data retention. On Claude Platform, the fork comes inside the Verification Portal: the company follows the prompts, stops once they reach the terms, and continues along the route that it chose before starting. Acceptance there can't be undone by the company itself.